**Worked example: from a prompt to a saved deck in Claude**

Mara, a marketing manager on a paid Claude plan, needs a short deck for a planning meeting. She writes her prompt in three parts, following the pattern of context, action, and rules:

> I lead marketing for a small furniture brand, and on Monday I present our spring campaign plan to the sales team. My notes are pasted below. Turn them into a deck. Use six slides, plain language, and no more than three points per slide.

The first sentences set the stage by providing context. "Turn them into a deck" defines the task, or action. The final sentence specifies the rules for format and style.

What Claude produces is an artifact, the name for an output you create with Claude. Artifacts come in several kinds: designs, decks, living documents, code, diagrams, and interactive tools. Mara's plan matters here, since decks are one of the three kinds available on paid plans, along with designs and living documents.

The first version sounds too formal for colleagues she sees every day. Mara treats it as a starting point and fixes the tone with more specific context:

> The sales team knows me well and already knows the product line. Make the wording more casual and drop the product introductions.

Because she is on a paid plan, the deck is saved in the Artifacts tab. She can return there to keep editing it before Monday and to share it.